**Can I switch on domain capture in Claude Enterprise as a trial and turn it off if people complain?**

No. Domain capture can't be reversed once it is enabled, so it doesn't work as a trial. It is an organization-level setting that enforces one policy: no non-Enterprise Claude accounts can exist on your verified domain.

To enable it, go to Organization settings > Organization and access, scroll down to Security, and toggle on **Migrate accounts using your domain**. The admin UI displays a prominent confirmation before you proceed.

Review the affected accounts first, and confirm that the prerequisites are fully in place: restricted organization creation on the verified domain, DNS domain verification, actively enforced SSO, and JIT provisioning or SCIM.